**Briefing: "Claude for Marketing Ops and Analytics"**

**What it is.** "Claude for Marketing Ops and Analytics" is an Anthropic webinar offered on demand. Its subject is Claude Cowork, and specifically the Cowork workflows that two members of Anthropic's own marketing team run every week. "Ops" in the title is short for operations.

**Who presents.** The featured speakers are Annabel Custer, who works in Campaign Operations at Anthropic, and Ian Chan, who works in Marketing Operations & Analytics at Anthropic.

**First demonstration.** Chan and Custer walk through how they rebuilt a weekly metrics report using Claude Cowork. By Anthropic's account, putting the report together used to take two days and now takes two hours.

**Second demonstration.** After the report, the speakers turn to the campaign ops intake process, which Anthropic describes as fully automated. The example they show is a webinar build, also fully automated, that completes steps across multiple systems. Slack, Salesforce, HubSpot and Goldcast are named as examples of the systems involved.

**Scope of the claims.** Both workflows come from Anthropic's internal marketing practice. The change from two days to two hours is Anthropic's figure for one weekly report produced by its own team.